**Decision guide: keeping scheduled agents lean**

Scheduled agents run every day whether anyone is watching or not. Shahboz Ibragimov, who described his Nakama fleet of sales agents on Claude Managed Agents on October 16, 2026, warned that waste therefore adds up, in cost and in reliability. The choices below draw on what the Anthropic Japan business development representative reported.

**An agent's behavior needs to change.** Update its existing instructions. Adding to them instead of updating them is one of the common mistakes he named.

**You are deciding what an agent should see.** Give it what its task calls for. Supplying more context than the task needs was also on his list of mistakes. In his fleet each agent has one job, which keeps its instructions focused on that job.

**You are choosing a model and effort level.** Avoid running every job on the biggest model at the highest effort level, the third mistake he listed. Effort level is how long the model thinks before it answers. Ibragimov sets it apart from the model choice and turns it up only where reasoning is hard, such as the customer replies drafted by his agent Henji.

**You are deciding when an agent runs.** Each of his working agents is on a schedule: it wakes up, does its pass and stops.

**Drafts keep missing your tone.** His advice is that a detailed prompt is not needed every time. Describe the job once, let Claude draft, fix the draft and let it keep the fix. He holds that the knowledge base matters more than the prompt, because Claude takes its context from saved corrections and past interactions. His agents share memory, so one correction is reused everywhere. Getting drafts to sound like him took a few hundred cheap rounds of drafting, fixing and saving.